Priya is writing the first-day checklist for new hires at a logistics firm and is stuck on one line: does each person have to sign in to an account before using Claude on their laptop?

For Claude Desktop on third-party (3P), the answer depends on the deployment:

- **Your cloud provider or gateway, configured from MDM (device management), a local file, or a bootstrap server**: users need no Claude account.
- **Enterprise Admin Console**: users sign in with a Claude account to receive their settings.
- **Claude API**: users can sign in with Claude Console.
- **Claude for Government**: users sign in with a Claude for Government account.

Priya's firm pushes its gateway configuration through MDM, so her checklist needs no Claude account step. If the firm delivered settings through the Enterprise Admin Console, she would add a line telling new hires to sign in with a Claude account.